**Unrequested drafts in Slack**

Reporters at a regional newsroom find message drafts in Slack that a morning scheduled task saved with no approval. Editors find the clutter confusing, and Malik, the IT lead, has already set `mcpWriteToolsAlwaysAllowEnabled` to `false`.

In Claude Desktop on 3P, version 20.12914.0 or later, Claude saves drafts in the user's own Slack without asking, also in scheduled runs, if Slack's own MCP server has no policy entry for `slack_send_message_draft`. Sending a message follows the same approval rules as any other tool.

Malik's key isn't enough, because it adds no prompt in Auto mode, where a safety classifier decides. To have Claude ask before every draft, in every mode and in scheduled runs, he sets the tool in Slack's `managedMcpServers` entry:

```json
"toolPolicy": { "slack_send_message_draft": "ask" }
```